On her first week as a security engineer at a game studio, Mei hears that Claude Code can check code for vulnerabilities. She asks a colleague what she actually has to type to get started.

Getting started with the Claude Security plugin for Claude Code, which is in beta, takes three steps. She installs the plugin, runs the command below, and then chooses an option.

```
/claude-security
```

There are three options. Scan Codebase covers the whole repository. Scan Changes applies the same analysis to a pull request, a single commit, or the changes on a branch. Suggest Patches turns confirmed findings into patches. Since Mei wants a first look at the studio's entire project, Scan Codebase is the one she picks.